Dr. Okafor runs a genomics core and is an Owner of its Claude Team organization. One postdoc has built a reusable RNA-seq routine in Claude Science, and colleagues keep asking him to add them to it one by one. Okafor would like the whole organization to have it at once.

On Claude Team and Enterprise plans, an Owner can add a member's skill or plugin for everyone. A skill saves a pipeline so that others can run the same steps on their own data, and a plugin bundles several skills with the connectors they use. The order matters, because the Owner can add it for everyone only after the member has published it. Okafor checks the **Publishing** policy, asks the postdoc to select **Publish to org**, approves the request if review is required, and then sets **Default access** on the published copy.